**Q: What exactly goes wrong if our admin accepts the Platform Zero Data Retention terms too early?**

A: End customers that Anthropic hasn't approved would get zero data retention (ZDR). Accepting the terms in the Verification Portal turns on ZDR access to the models they cover in every workspace that lacks 30-day retention, and that includes the Default Workspace. Any unapproved customer whose requests run through one of those workspaces would receive ZDR there. For a Claude Platform vendor whose end customers apply to Anthropic directly, the fix is ordering: first set up one ZDR workspace for approved customers and one 30-day-retention workspace for everyone else, and then accept. The one exception is a vendor that uses only a model for which Anthropic gave a later date.